The setup tool at a bike-share operator creates one support agent per city. One morning a call to `client.Beta.Agents.New()` came back with a server error, and the logged response carried `x-should-retry: true`, yet no second attempt followed. The Go developer suspected a bug and considered wrapping the call in a loop.

This is intended behavior in the Anthropic Go SDK. Create methods with restricted retries, such as this beta method, are retried only after a 429 response or a failure to connect. Every other error goes straight to the caller, and the `x-should-retry: true` header does not change that. A blind loop is risky, because the Claude API may have created the agent despite the server error. The same holds when a connection drops or times out after the request was sent. The tool should check whether the agent exists and call the method again only if it is missing.